# Troubleshooting: Claude Desktop on 3P doesn't connect to Claude in Chrome

**Symptom:** The Claude in Chrome extension is installed in Google Chrome or Microsoft Edge, yet Claude can't use that browser in tasks or Code sessions in Claude Desktop on third-party (3P).

**Cause 1: the organization isn't eligible.** On 3P, the extension relies on the work-account sign-in to Claude Desktop, which exists only for organizations managed from the Enterprise Admin Console. A device configured by MDM, a local file or a bootstrap server should use the built-in browser instead.

**Cause 2: the accounts don't match.** The connection is automatic once the user has signed in to the extension with the same work account used in Claude Desktop. Compare the two accounts, and sign in to the extension again with the work account if they differ.

**Cause 3: an older app and a switch that is off.** Releases before Claude Desktop 20.24353.0 don't connect to Claude in Chrome while **Allow local MCP servers** is off. An admin finds that switch on the **Connectors** page under **Desktop 3P** and should keep it on for as long as any device runs such a release.

**Cause 4: a Windows browser policy.** On Windows, the link between app and extension is a native messaging host, which Claude Desktop registers separately for each user. A browser whose `NativeMessagingUserLevelHosts` policy is disabled ignores that host, and Claude is left without the browser. Microsoft's security baseline for Edge disables this policy, so Edge devices that follow the baseline show the symptom. Enabling the policy allows the connection. Be aware that the change is broader than Claude Desktop: the browser can then use the per-user hosts of other programs too.